A newer timestamp on a Claude Tag Slack workspace record means one thing reliably: the workspace should be read again. It does not establish that a setting is different, because the record can change in ways that appear in no response, although any setting change does advance it. A Bundle being attached or detached is not enough on its own to advance it. The Anthropic Terraform provider exposes this value as `updated_at` on items from `anthropic_beta_claude_tag_slack_workspaces`.